Self-hosted and under Legacy ZDR: both conditions together describe the exception to the zero data retention (ZDR) status of Claude Managed Agents. Any other use of the beta product is not eligible for ZDR. Subscribing to webhooks, which report major state changes to an HTTPS endpoint, does not alter this, since webhooks are part of Managed Agents and share its ZDR status along with its exception.